An index error crashes a marathon-training coach about once a week. The Python code asks Claude to condense the chat, sees HTTP 200, and reads the first item of `content`, which turns out to be empty.

With on-demand compaction (Claude API beta), a summary exists only if the summarization call ends normally, with text and no tool call. Any other ending still yields a 200, with empty `content`. The code should test `stop_reason` before touching the `compaction` block:

```python
summary = client.beta.messages.create(
    model="claude-opus-5-6",
    max_tokens=16000,
    system=SYSTEM,
    betas=["compact-2026-09-04"],
    messages=history,
    compaction={"type": "summarize"},
)
if summary.stop_reason == "compaction":
    history = [{"role": "assistant", "content": summary.content}]
```

A call without a summary is billed all the same and appears in `usage.iterations`, showing zero usage when no call could be made. In every case the coach can keep its history, carry on and compact later.